# Configurations that a Claude apps gateway warns about when it starts

A policy that lacks `desktopHome` while depending on `chatSessionRetentionDays` or `coworkTabEnabled: false` draws a warning, added ahead of Claude Desktop's November 10 change. AWS GovCloud upstreams combined with other upstreams draw one too, as do base URL variables found in the environment. A further warning covers a case where a custom model id, listed by name in one policy, is also allowed by another policy's `availableModels`. All four were Claude apps gateway start-up warnings that shipped with Claude Code 2.1.319 (November 6, 2026).